A developer at an architecture firm adds screen presenting to the firm's Windows review tool. During testing a call comes back with 6003, and she wants to label every related number before release.

The Zoom Video SDK for Windows groups share errors together in the `ZoomVideoSDKErrors` enum:

```cpp
// Share errors
ZoomVideoSDKErrors_Session_Share_Error = 6001,
ZoomVideoSDKErrors_Session_Share_Module_Not_Ready = 6002,
ZoomVideoSDKErrors_Session_Share_You_Are_Not_Sharing = 6003,
ZoomVideoSDKErrors_Session_Share_Type_Is_Not_Support = 6004,
ZoomVideoSDKErrors_Session_Share_Internal_Error = 6005,
```

Her 6003 is `Session_Share_You_Are_Not_Sharing`. The neighbors cover a share module that is not ready (6002), an unsupported share type (6004) and an internal share error (6005), with `Session_Share_Error` at 6001. Comparing against the enum names keeps her code readable. These five codes appear in the Windows API reference of the partner-built Zoom plugin in anthropics/knowledge-work-plugins.